`DIR/state.md` is the progress file in the run directory of `/math-proof:siege`, a math-proof plugin skill for Claude Code. Claude is instructed to rewrite it after every step with the protocol, settings, current phase, attempt counters and a growing log of one line per step. The log includes each round's wave cap and each wave's worker type and last TOTAL line, for example:

```
cap 10, math-proof-worker-deep ×9, answered 8, partial 1, no answer 0
```

The skill calls the file Claude's only memory if the conversation is compacted, and says to reread `state.md` and `SKILL.md` when unsure where it is.